An archived project tag key can still be looked up through the Claude API's beta organization endpoints, in the same way as one that has not been archived. The caller places the key's ID in the `project_tag_key_id` path segment of a GET request and receives that one key. The operation that does this is called Get Project Tag Key:

```
GET /v1/organizations/apps/project_tag_keys/{project_tag_key_id}
```